Halfway through a long warehouse-automation session, Dmitri's agent lost access to a tool for cancelling orders, as he intended. Later the early messages were replaced by a summary, and he wondered where the record of that withdrawal had gone.

In the beta Messages API (`POST /v1/messages`), the summary is a `compaction` block. Under the compact-2026-09-04 beta, its `tool_changes` array can hold `tool_removal` entries (`BetaResponseToolRemovalBlock`). Each one records a tool of the request's `tools`, or an MCP tool or toolset, that the compacted range withdrew:

```json
{"type": "tool_removal", "tool": {"type": "tool_reference", "name": "cancel_order"}}
```

Dmitri must send the entry back unchanged, along with its block. If `tool_changes` is absent because the server did not record the changes, the request's `tools` apply after the summary, and he sends the changes himself in a `role: "system"` message after the block.